Looking up prices is only half the job for Aiko, who coordinates exports at a tea cooperative. She also has to reserve space for the cargo, and she wants to know whether a Claude add-on goes that far or stops at searching.

The Flexport plugin in the Claude marketplace goes that far. Its listing says Flexport helps users create freight bookings through Anthropic, and two of its 16 listed tools are booking tools: `rates_instant_book` and `rates_book_without_rate`.

Aiko could overlook them when scanning the list, because both begin with `rates_` and sit among the quote and pricing tools such as `rates_request_rate` and `rates_search_instant_price`. The word "book" in each name sets the pair apart. She can add Flexport with the "Add to Claude" option on its marketplace page.